**Q: Is running our whole eval suite the only legitimate way to test a speed tweak on a Claude API workload? It gets expensive.**

No. Choose the cheapest route that can actually see the change, which depends on what the change touches:

- The whole eval (your quality test set), when it alters what the model sees or writes across a task.
- One request shape, timed with a probe, for prompt caching, a shorter prompt or a per-call setting.
- Your logs, when it acts on the shape of traffic.
- A count on recorded runs, for a limit.

The cheaper route settles how you observe the effect on the wait. A timing tells you nothing about quality, so a change timed on one request still has to pass the eval before you call it a win.